**A `tool_result` with `status: "running"` in `messages`**

A `tool_result` block can have `status: "running"` when an application uses async tools with Claude. If such a block is in `messages`, a request that sets `compaction` (on-demand compaction, beta header `compact-2026-09-04`) returns a 400 error. The error depends on the block being present, not on the state of the tool, so it continues after the tool has finished for as long as the block stays in `messages`. Token counting requests that set `compaction` receive the same error.